**I'm new to this and I keep seeing two different batch prices for Claude Haiku 5.5. Which one would I actually pay?**

That depends on how long the prompt is. On the Message Batches API, which handles Claude Messages requests asynchronously, Claude Haiku 5.5 has a threshold at 100,000 tokens. MTok below means one million tokens.

- Prompts up to 100,000 tokens: $0.05 / MTok input and $0.25 / MTok output.
- Prompts over 100,000 tokens: $0.25 / MTok input and $1.25 / MTok output.

The longer prompts raise both rates fivefold, output included. For comparison, Claude Haiku 4.5 has a single batch price of $0.50 / MTok input and $2.50 / MTok output. That is double the long-prompt rate of Haiku 5.5 and ten times its short-prompt rate.